An effective statistical verification prompt for Claude in Claude.ai spells out both what to extract and how to report it. It asks Claude to go through the paper systematically, pull out every p-value, mean, standard error, sample size and test result, and then rerun each analysis on the authors' actual data. For each claim, the prompt requests three items: what the paper states, what Claude calculated, and whether the two match.